**Logging an agent's reasoning from the event stream**

A developer who plans to save the reasoning of a Claude Managed Agents session by capturing its thinking events will end up with no reasoning text in the log. Extended thinking is active by default in these sessions, yet the events tied to it only mark progress and hold none of the thinking itself. Those events have the type `agent.thinking`.